A brewery group's handbook site has a page titled "How Claude is configured," copied from the notes an administrator took while saving each option. Employees report that what they can actually do doesn't always match that page.

Those notes record what was configured, which can differ from what Claude Enterprise enforces. The Compliance API's effective organization settings endpoint, `GET /v1/compliance/organizations/{org_uuid}/settings`, reports the enforced state of one linked organization and not the last-stored configuration. It applies four things before returning values:

- Regulatory restrictions, such as HIPAA
- Feature-availability rules
- Defaults for the organization type
- Dependencies between features

One dependency shows the effect: `code_execution_network_egress_enabled` is `false` whenever code execution is off. The handbook page can be generated from this endpoint with a Compliance Access Key carrying `read:compliance_org_data`, and labeled as enforced values that may differ from what an administrator set.